A shipping-container marketplace runs an in-house service that decides who may do what on its agent server, and it forwards tracing data to a monitoring vendor. Its upgrade plan for self-hosted Claude Managed Agents 0.20.0 lists only images and backups, which leaves out two items.

First, a deployment with its own authorization service must update that service's rules along with the deployment's settings. Otherwise, the server doesn't start, or the rules allow more than intended.

Second, a deployment that uses `inference.headers`, exported traces or `OTEL_LOGS_EXPORTER` must check its headers and telemetry. Skipping the check has three possible results: the server might not start, it might export its log, or its MCP and model calls might be rejected.

Both items are due before the maintenance window.